**When `https://` is the wrong scheme for an MCP resource**

`https://` is not the recommended URI scheme for every Model Context Protocol (MCP) resource whose contents come from the internet. Under specification version 2026-07-28, the deciding factor is whether the client can fetch the resource from the web on its own. If it can't, the server SHOULD prefer another scheme or define a custom one. The recommendation stays the same when the server itself downloads the contents over the internet before handing them to the client. A resource here means data that a server exposes to clients under a unique URI.